A solo founder has two free weekends and an ambitious design for a Zoom meeting assistant. He doesn't want to spend months building before learning whether the pieces fit together, and he asks what he should make first.

The plan-zoom-integration skill gives Claude an instruction that answers this. The skill belongs to the partner-built Zoom plugin in Anthropic's knowledge-work-plugins repository and creates practical build plans for Zoom integrations. The sixth and last step of its workflow reads: "End with the smallest deliverable that proves the architecture."

That sentence sets two conditions. The deliverable has to prove the architecture, and it has to be the smallest one that does so. A plan for the founder's assistant therefore closes by naming that piece of work, after covering the user flow, Zoom surface, auth, phases, and risks.